**Our storage bucket holds one file called "latest checkpoint" for Access Transparency verification. We're extending the check from one child org to four. Does that layout still work?**

It needs to become four files. A checkpoint is the signed statement that commits to every entry so far in an Access Transparency transparency log (beta), and each child organization has its own log. A saved checkpoint therefore belongs to the one child whose log produced it and cannot serve as the starting point for a sibling.

Keep one saved checkpoint per child, for example under a path named for that child's organization UUID. With Anthropic's verifier, `axt-verify`, `--save FILE` writes the checkpoint a run verified, and `--from FILE` makes the log prove on a later run that it still extends that checkpoint. Give each child its own `FILE`.